A team with an eval in its project can see dropped `thinking` blocks expressed as numbers it already tracks. Two quantities are compared, eval scores and token usage, once for the case where `thinking` blocks are dropped and once for the case where they are not. The blocks in question are those invalidated when code edits the `system` prompt, `tools`, or prior messages in Claude Messages API requests. Claude Code produces this comparison through the `claude-api` skill when you run `/claude-api preserved-thinking-migration`.